With an exam on Friday, Leila has spent twenty minutes dragging the slider on an orbit animation that Claude made for her. It all feels clear while she watches, but she isn't sure she could predict what happens without looking. She has started writing flash cards by hand to check herself.

Claude can turn an inline visual, the explainer graphic it builds inside a chat answer, into a quiz. It builds the quiz using the same panels, asks questions about what the visual shows, takes her answers and tells her what she got right.

In the same conversation, Leila can type: "Quiz me on what this animation shows. Ask me what happens at different points in the orbit and tell me if I've got the trade-off right." Claude then uses the three orbit panels she has already studied to pose its questions.